An old one-line `openssl` command in a developer's notes produces a self-signed certificate and leaves every extension to the system defaults. He plans to reuse it to connect a concert-ticketing MCP server to Claude.

The manual Docker Compose flow for MCP tunnels on Claude Platform (research preview) needs a CA (certificate authority) that meets the certificate requirements, and the defaults in `openssl.cnf` depend on the distro. The reference command therefore spells out each extension:

```bash
openssl req -x509 -newkey rsa:2048 -nodes \
  -keyout data/ca.key -out data/ca.crt \
  -days 3650 -subj "/CN=mcp-tunnel-ca" \
  -addext "basicConstraints=critical,CA:TRUE" \
  -addext "keyUsage=critical,keyCertSign,cRLSign" \
  -addext "subjectKeyIdentifier=hash"
```

Run from `mcp-tunnel/` with `openssl` 1.1.1 or later, it creates an RSA 2048 key in `data/ca.key` and a certificate valid for 3650 days in `data/ca.crt`. This CA signs the server certificate and is registered in the Claude Console.